# Decision guide: matching a Big Cartel problem to a skill

The Claude marketplace plugin BigCartel Sales & CRO Skills - Automations.app divides its work among separate skills. This guide pairs four common shop problems with the skill whose marketplace description covers each one.

**Shoppers add items and then leave.** Choose `audit-big-cartel-cart-and-checkout`. It diagnoses cart or checkout drop-off, the point at which buyers abandon a purchase they had started. The diagnosis draws on two inputs: public storefront signals and funnel data supplied by the merchant. Its aim is fewer shipping, variant and payment surprises.

**Product pages convert poorly.** Choose `improve-big-cartel-product-pages`. The listing describes it as improving product-page conversion for artists, makers and independent shops. It works on photos, variants, sizing, price, stock and accurate product copy.

**Delivery terms or policies are unclear.** Choose `improve-big-cartel-shipping-and-trust`. This skill aims to reduce failed sales that come from unclear shipping regions, dispatch, taxes, returns, preorder delivery or trust signals.

**The email list is small.** Choose `grow-big-cartel-email-signups`. It helps build an opted-in list, one made up of people who agreed to join. Its coverage includes optional inline or popup forms, launch alerts, consent and welcome drafts. Poptin installation planning is part of it only when the merchant chooses that route.

Shipping appears in two of these descriptions. The cart and checkout skill treats it as one of three kinds of surprise to reduce, while the shipping and trust skill deals with unclear regions, dispatch and preorder delivery, among other causes of failed sales.